**Q: What value do I send from my MCP server for a five-minute cache? And how do I say "don't rely on this at all"? Would -1 work?**

For five minutes, set the time-to-live field `ttlMs` to 300000, since it's measured in milliseconds. A `tools/list` result would look like this in shorthand:

```
{ tools: [...], ttlMs: 300000 }
```

Under the Model Context Protocol (MCP) specification, version 2026-07-28, a positive value means the client SHOULD consider the result fresh for that many milliseconds after receiving the response.

Avoid -1, because servers MUST provide a `ttlMs` that is `>= 0`. Send `0` instead. The response then SHOULD be considered immediately stale, and the client MAY re-fetch every time it needs the result.